Stream-first names a sequence in Claude Managed Agents: the session event stream is opened, and only then is the `user.message` sent. The rule exists because a stream delivers only the events that occur after it opens. For the beta PHP SDK, this puts `streamStream()` above `events->send()` in the code.

```php
$stream = $client->beta->sessions->events->streamStream(
    $session->id,
    requestOptions: ['transporter' => new GuzzleHttp\Client(['stream' => true])],
);
$client->beta->sessions->events->send($session->id, events: [[
    'type' => 'user.message',
    'content' => [['type' => 'text', 'text' => 'Review the auth module']],
]]);
```